**Zoom App types in the In-Meeting Apps guide**

The Zoom plugin's In-Meeting Apps guide, found in Anthropic's `knowledge-work-plugins` repository, sorts Zoom Apps into five types:

- Sidebar app, a panel alongside the meeting
- Immersive app, which uses the full-screen Layers API
- Camera mode, a virtual camera overlay
- Collaborate, a shared state app
- Background app, which runs without visible UI

A table in the guide pairs each type with a short description and the key APIs used to build it.